**Q: Python Claude Agent SDK. Need API calls to go through our gateway. How?**

Set `ANTHROPIC_BASE_URL` in the `env` option, which supplies environment variables to the Claude Code process that runs the session:

```python
from claude_agent_sdk import ClaudeAgentOptions

options = ClaudeAgentOptions(
    env={"ANTHROPIC_BASE_URL": "https://gateway.example.com"},
)
```

Python merges this over your inherited environment, so nothing else needs copying. The TypeScript SDK replaces the environment instead, so there you would write `env: { ...process.env, ANTHROPIC_BASE_URL: "https://gateway.example.com" }`.

Variables passed through `env` can also configure Claude Code itself. That includes tuning API timeouts and stall detection, which the TypeScript and Python SDK references cover under handling slow or stalled API responses.